**Does the Zoom plugin for Claude have anything on debugging Team Chat messages?**

Yes. The partner-built Zoom plugin in Anthropic's knowledge-work-plugins GitHub repository has a troubleshooting page titled "Message Issues" inside its team-chat skill, at `partner-built/zoom-plugin/skills/team-chat/troubleshooting/message-issues.md`. It deals with two problems. The first, "Messages Not Sending", asks you to confirm that you are using the correct API, since the Team Chat API and the Chatbot API take different credentials. The second, "Card Not Rendering", has you check the card's JSON payload against known-good examples and rebuild it from a minimal card. The plugin as a whole is meant for planning, building, and debugging Zoom integrations.